The backlog for a video-game QA agent includes a ticket to build a preprocessing service. It would strip old crash dumps and stale reasoning from each request before sending it to Claude. The engineer would prefer not to run another service.

Server-side context editing, a beta capability of the Claude API, does that work inside the API. Its strategies are applied before the prompt reaches Claude and clear specific content from the conversation history. The application keeps its full, unmodified history and doesn't need to sync with the edited version.

There are two strategies, and each can be configured independently. `clear_tool_uses_20250919` handles tool results such as the crash dumps, and `clear_thinking_20251015` handles `thinking` blocks from earlier assistant turns. The engineer can therefore be aggressive about dumps while keeping more thinking. Requests need the `context-management-2025-06-27` beta header.